**Follow-up offers in tax-season-organizer**

The tax-season-organizer skill in Anthropic's small-business plugin lists two nearby follow-ups besides `/close-month`. One is "cash forecast," handled by `cash-flow-snapshot`, which confirms that the tax payment clears on its due date. The other is "who owes me money," handled by `invoice-chase`, for cases where collections need to cover the payment. Claude is told to offer at most three follow-ups and to skip any offer the owner already declined in the session.